**Excel demo agent: what the setup includes**

The Excel demo agent in anthropics/claude-agent-sdk-demos, located in `excel-demo/agent`, has a setup made of three parts. The first is Python 3.13.5. The second is LibreOffice, which is there for formula recalculation. The third is a Python virtual environment that carries the required packages, `openpyxl` and `pandas`, and that is stored in the `.venv` directory.